A security review run in the same long conversation that debugged the code can be skewed by what came before. Anthropic warns, in its November 25, 2025 guide on CLAUDE.md files, that leftover debugging details may lead Claude to miss issues or dwell on already-resolved concerns. The Claude Code feature it recommends for this is the subagent, whose context is isolated so that earlier tasks do not interfere with the new analysis.